**Q: What Zoom OAuth scopes do I pick for working with the survey attached to a meeting? I want to view it, change it and remove it.**

Three scopes cover those actions, according to the granular OAuth scopes reference in the partner-built Zoom plugin of anthropics/knowledge-work-plugins. Getting a meeting survey uses `meeting:read:survey`, updating one uses `meeting:update:survey`, and deleting one uses `meeting:delete:survey`. Each is also available with an `:admin` or `:master` suffix. The update endpoint, for instance, is listed with these forms:

```
meeting:update:survey
meeting:update:survey:admin
meeting:update:survey:master
```

The read and delete scopes take the two suffixes in the same way, as in `meeting:read:survey:admin` and `meeting:delete:survey:master`.